A work item's `secret` field (`Secret` in C# and Go) is a per-session value that must reach the self-hosted worker in Claude Managed Agents (beta). When it doesn't, the work item fails and the worker logs `the work item carried no sessions token`, which Go surfaces as the `ErrSessionMemoryNoToken` error. Either your code failed to pass the secret along, or memory stores on self-hosted sandboxes aren't enabled for your organization. Forward the secret. Contact support if the message persists on a worker that polls and runs sessions in a single process.